On Monday the developer of an aquarium-care chatbot fixed the one cause of lost caching that the API had named. On Tuesday a different cause appeared, and a colleague suspects that the fix broke something.

A new reason does not have to mean a regression. Cache diagnostics on the Claude API compares a request with the previous one and reports only the earliest divergence in `cache_miss_reason`. Any later differences can stay hidden behind it. If the chatbot both stamped a time into its system prompt and edited old messages, removing the reported problem lets the next one surface, for example `messages_changed` after `system_changed`.

The practical method is iterative. Fix the type that is reported, run closely spaced turns again with `diagnostics.previous_message_id` set to the latest response `id`, and repeat. When `diagnostics` comes back `null` on those turns, nothing diverges before the last breakpoint.